**Q: Which beta header does the `anthropic_beta_external_storage` data source send, and can I add more?**

In the Anthropic Terraform provider, this data source always sends `efs-2026-10-01` in the `anthropic-beta` header, so you don't have to supply that value. Extra values go in `betas` (List of String), the data source's one optional argument:

```hcl
data "anthropic_beta_external_storage" "example" {
  external_storage_id = "estrg_..."
  betas               = ["..."]
}
```

Whatever you list in `betas` is additive. Those values are sent in addition to `efs-2026-10-01` and in addition to the provider's own `betas`, so the header carries values from all three places.